**Worked example: filling in the later sections of a math teacher plan**

Suppose a teacher's math lesson is being tiered with the `k12-lesson-differentiation` skill from anthropics/k12-teacher-skills. Four later sections of the teacher plan can be completed with the sample wording in the skill's math reference.

*Formative Check* needs two elements. The mid-lesson checkpoint names a trigger or artifact: "After P2, scan whiteboards: if fewer than half show a correct representation, pause and remodel with a tape diagram before P3". Writing "Circulate and observe" would not pass. The exit ticket then sorts students by criteria written for this lesson. Got it might mean solving a parallel problem and explaining the strategy in a sentence, Almost there a correct answer with no explanation or one step missing, and Needs re-teaching an inability to set up the representation independently. Bare labels without such criteria fail.

*Anchor Activity* inserts `from_shared: anchor_activity`, the early-finisher task that appears on every worksheet, followed by one line for the teacher alone on when to deploy it and why it demands mathematical reasoning.

*Flexible Grouping* gives each tier one bullet of at most 15 words stating its placement signal. One sentence names the evidence basis; with no data, that is "Default profile applied — no diagnostic data available". A closing note reads "Groups are revisable — revisit after the formative check."

*Next Steps* reuses the three exit-ticket buckets. Got it links to the forward standard or an upcoming lesson. Almost there receives a targeted small-group or conferring move aimed at a specific gap. Needs re-teaching receives a specific reteach strategy, or a Tier 2/3 flag if the gap is persistent.